Moving forward through a long list of chats in the Claude Compliance API takes one value from each response and hands it to the next request. On `GET /v1/compliance/apps/chats`, that value is `last_id`, and the parameter that receives it is `after_id`. Code should not decode or read meaning into this cursor or into `first_id`, because both are opaque and their format can change with no warning.